# Timeline: how sec-default tracks one model call

sec-default is the security mod built into Claude Code for organizations. A mod is a plugin whose hooks module intercepts engine events, and the mods a person installs sit in the user tier. A mod's own effects open no permission dialog, so sec-default keeps a person's mod from using them to carry out the model's call before that call is allowed. It does so on a best-effort basis.

**1. The input becomes whole.** From this moment sec-default remembers what the model sent, whichever loop it came from, for the newest 256 calls. The engine notifies the built-in copy through a `tool.call` that runs nothing. That notice is raised beneath `turn.step`, which puts it ahead of `session.append` and covers forks, and it is also raised as a replayed call starts.

**2. A person's mod sees the input.** A mod hooking `turn.step` receives empty pieces until sec-default has been told, and then the call's input pieces arrive together.

**3. A mod attempts the same effect early.** sec-default runs `$.tool.check` past the user tier and consults only the rules, treating the call as Bash where an `mcp__` tool's text goes to a shell. An allow lets the effect through. Any other answer brings a one-line refusal naming `tool.run`, the event where a mod serves an allowed call. A repeated `$.agent.call` is the exception: it is checked as the model's call is, not refused.

**4. The call runs.** At `tool.run`, ahead of the hooks beneath, the call is forgotten, and so is an earlier one like it.

**5. The call never runs here.** If it was refused, answered by a hook, dropped, rewritten away or routed to another machine, it stays remembered until the person's next prompt. A prompt queued while a call is under way clears neither that call nor what was rewritten away from it.